Someone switching a Zoom integration off the JWT app type should get three things in an answer: an explanation that the Marketplace JWT app type is deprecated as far as the REST API is concerned, the token request itself, and guidance on where tokens are stored and refreshed server-side. This is the answer pattern set for Claude under "Server-to-Server OAuth Migration" in the rest-api skill of the partner-built Zoom plugin.